**Four privilege markings compared: the ip-legal cease-desist triage memo**

When the `/ip-legal:cease-desist` skill in Anthropic's claude-for-legal ip-legal plugin triages an incoming cease-and-desist letter, Claude inserts exactly one privilege inheritance block in the memo. The choice depends on the user's role, read from `## Who's using this` in the plugin config, and on the matter type, because privilege turns on who prepared the memo and what it is about.

| Role and matter | Marking | Handling |
|---|---|---|
| Lawyer or legal professional | Attorney-client and/or work-product material | Do not forward, attach to an insurance tender without scrubbing, or share with the counterparty. Store with privileged matter material and mark per house privilege conventions. |
| Registered patent agent, patent matter before the USPTO | Privileged under the narrow federal patent agent-client privilege | The same three prohibitions apply. Matter-specific privilege decisions go to supervising counsel. |
| Registered patent agent, non-patent matter | CONFIDENTIAL — NOT PRIVILEGED | Bring it to counsel for marking, and do not forward it as privileged. |
| Non-lawyer who is not a registered patent agent | CONFIDENTIAL — NOT PRIVILEGED, unless and until a licensed attorney reviews it | Keep it inside the legal review chain and let counsel mark it. |

Both patent agent rows rest on *In re Queen's University at Kingston*, 820 F.3d 1287 (Fed. Cir. 2016). The skill cites it for a privilege covering matters reasonably necessary and incident to prosecuting patents before the U.S. Patent and Trademark Office (USPTO), and nothing outside that practice. Trademark, copyright, open source, trade secret and contract matters therefore fall in the third row.

Errors hurt either way, the skill warns. A false "privileged" marking creates a discoverable admission that reads as a concession, and under-marking a genuinely privileged memo can waive the protection. Non-lawyers are told that forwarding an unreviewed memo as "privileged" does not make it so and can harm them if the matter becomes contested.